After an office move, a workplace operations analyst has to add new bookable spots in Zoom, fix a few existing ones, remove those that are gone and fetch a scannable code for each.

These tasks map to the Workspaces tag of the Zoom Rooms API, inventoried in the Zoom plugin's `rooms.md` (anthropics/knowledge-work-plugins):

```
GET    /workspaces                         listWorkspaces
POST   /workspaces                         createWorkspace
GET    /workspaces/{workspaceId}           getWorkspace
PATCH  /workspaces/{workspaceId}           updateWorkspace
DELETE /workspaces/{workspaceId}           deleteWorkspace
GET    /workspaces/{workspaceId}/qr_code   getWorkspaceQRCode
```

She lists what exists with `GET /workspaces` and creates new entries with POST on the same path. For a single workspace she fills in `{workspaceId}` and uses GET to read it, PATCH to update it or DELETE to remove it. Adding `/qr_code` to that path with GET returns the workspace's QR code. Every path is relative to `https://api.zoom.us/v2`.